**`expires_in` and `refresh_token_expires_in` in a refresh response**

`expires_in` and `refresh_token_expires_in` give the lifetimes of the two tokens that a successful (`200`) Linked billing refresh returns: `access_token` and a new `refresh_token`. Linked billing runs on Claude Platform OAuth, which is in beta. Anthropic's Python sample adds each lifetime to `issued_at`, a timestamp taken before the request is sent, and stores the results as Unix seconds.

```python
issued_at = int(time.time())
# ... send the refresh request ...
body = response.json()
tokens = ConnectionTokens(
    refresh_token=body["refresh_token"],
    access_token=body["access_token"],
    expires_at=issued_at + body["expires_in"],
    refresh_expires_at=issued_at + body["refresh_token_expires_in"],
)
```

`ConnectionTokens` is the sample's record for one customer's tokens.